**When a sort field for user activity is restricted**

Filtering by `project_id` narrows the sortable metrics to three: `last_activity_date`, `chat_metrics.message_count` and `chat_cowork_unified_metrics.chat.message_count`. Two further limits apply with or without that filter. Sorting on `last_activity_date` requires a date range opened with `starting_date`, and any sort value under `chat_cowork_unified_metrics` requires that Chat and Cowork unified be available. These restrictions govern the `order_by` parameter of List User Activity, the Claude API's per-user analytics endpoint for Claude Enterprise organizations.

```http
GET /v1/organizations/analytics/users?filter[]=project_id:claude_proj_...&order_by=chat_metrics.message_count
```